**A decision made in one chat, missing from the next**

Lena plans events. On Monday, in a Claude project for a spring conference, she and Claude worked out a full session schedule. On Wednesday she opened a new chat in the same project to draft speaker emails, and the schedule's details were not there. She had assumed that chats in one project read each other.

In a Claude project, context does not carry from one chat to another unless the information has been added to the project knowledge base. That knowledge base is the upload area on the right side of the project's main page, and its contents are used across all of the project's chats.

Lena saves the schedule as a text file, clicks the "+" button in the knowledge base and uploads it. Claude then uses the schedule as context in chats within that project.